**We serve dozens of companies from one project. What has to change per request so EFS attributes it to the right one?**

The user profile ID changes. Under Enterprise Frontier Safeguards (EFS, in beta) on Claude Models on Google Cloud (Google managed), the `anthropic-user-profile-id` header names the end customer behind a request. In Python, pass `user_profile_id` and the SDK writes the header:

```python
from anthropic import AnthropicVertex

client = AnthropicVertex(project_id=project_id, region="us")

message = client.messages.create(
    model="claude-fable-5-2",
    max_tokens=256,
    messages=[{"role": "user", "content": "Hello"}],
    user_profile_id=profile_id,
)
```

Look up that company's stored `uprof_` ID and supply it as `profile_id`. If your service forwards headers from end customers, you must overwrite `anthropic-user-profile-id` with your own value.